**Keeping the daily-brief agent from rewriting its user's rules**

An agent that reads messages from other people could be pushed to alter its own instructions, and Anthropic's daily-brief quickstart for Claude Managed Agents blocks this for the user's rules at the filesystem level. The rules are kept in a memory store with a read-only mount, named `preferences`, which the agent has no ability to modify. Caution is still needed at review time, because the README warns that the contents of `proposals.md` count as untrusted text.